A photography studio's booking tool decides that a stored price guide is permanent whenever the upload response has no expiry field. After the developer modernizes the TypeScript upload code, every guide is treated as temporary.

The cause is how Claude Platform's Files API reports `expires_at`, the field that says when a file expires. Requests that send the old beta header `files-api-2025-04-14` get the field back only when an expiry is set, which is what the tool's check relied on. Through `client.files` with no beta header, the field is `null` for a file with no expiry. It is now present, so a test for absence gives the wrong answer.

The out-of-beta form, which needs SDK 0.119.0 or later, is the one to keep, with a comparison on the upload result:

```typescript
const permanent = uploaded.expires_at === null;
```

The Files API is not available on Amazon Bedrock or Google Vertex AI.